# Why a stalled Claude Code stream aborts after 5 minutes on Vertex or Foundry

On Vertex and Foundry, a Claude Code response stream that stalls is cut off once it has been idle for 5 minutes, which keeps it from hanging forever. This default was brought back by the June 8, 2026 release, Claude Code 2.1.169. Users who do not want the timeout can turn it off by setting `API_FORCE_IDLE_TIMEOUT=0`.